**Getting uncommitted config into every Claude Code worktree**

An environment variable file or a local config is often kept out of version control, yet each parallel Claude Code session may still need it in its worktree, the separate file tree that session works in. To have such git-ignored files copied into every worktree without committing them, list them in a file named `.worktreeinclude` and place it at the root of the repository.